A robotics lab's developer had hard-coded an assumption into her transcript importer: automated cloud coding jobs never show up. Then one did, and the importer flagged it as corrupt data.

Her rule was too strict. The importer reads the Compliance API's remote session list, the Claude Enterprise endpoint for sessions that run in the cloud. That list leaves out most runs of Claude Code cloud scheduled tasks, but "most" is not "all." It can return a run that belongs to a project in the new projects experience, which accounts for a run like the one she saw.

The importer should accept such runs as valid sessions. It should also avoid the opposite mistake of treating them as proof of full coverage, because most other runs of Claude Code cloud scheduled tasks remain absent from the list.